**Is there a separate set of parameters for async Claude streaming?**

*I've heard async streaming in the Anthropic Python SDK needs a differently built request. Do I have to maintain two sets of arguments?*

No. `model`, `max_tokens` and `messages` are passed just as in the synchronous call. Three things differ: you call `messages.stream()` on an async client, you open it with `async with`, and you read `stream.text_stream` with `async for`. In this example `async_client` is the SDK's async client:

```python
async with async_client.messages.stream(
    model="claude-opus-5-6",
    max_tokens=64000,
    messages=[{"role": "user", "content": "Draft a welcome email"}]
) as stream:
    async for text in stream.text_stream:
        print(text, end="", flush=True)
```

The synchronous version has the same shape with `client`, plain `with` and plain `for`, so one set of request arguments can serve both code paths.